A developer at a small travel-booking startup has built a customer-support assistant on another company's large language model (LLM). The team has decided to move the product to Claude, and she now has a folder of prompts that were worded and tuned for the old model. Her plan was to open each one and rewrite it by hand, guessing at what needed to change.

The Claude Console has a tool for this job, called the prompt improver. It can automatically adapt prompts that were originally written for other AI models. Instead of reworking every instruction herself, she can go to the Claude Console and use the prompt improver on her existing prompts so that they are adapted for Claude. Any developer switching a product from a different LLM to Claude can alter their prompts the same way.